**Draft Review: Fixing Outreach Against Common Room's Rules**

This review applies the formats guide from the Common Room plugin's compose-outreach skill (in Anthropic's knowledge-work-plugins repository) to a deliberately weak, illustrative email draft.

> Subject: Quick question
>
> I hope this email finds you well. I know you're busy but I've been following your company for a while. Could we book a demo? Could you also introduce me to your manager?

**Subject line.** "Quick question" is one of two vague subject lines the guide names as things to avoid, the other being "Following up". A subject should be 4-8 words, specific and curiosity-inducing, with a direct reference to the hook, which is the signal that prompted the outreach. The guide's model is "Question about your [feature] usage".

**First sentence.** "I hope this email finds you well" is filler. It also begins with "I", whereas an email opening should acknowledge the specific signal and start with "You", "Your team", "Saw that" or "Noticed".

**Second sentence.** Two faults appear together. "I know you're busy but..." is defensive language, and "I've been following your company for a while..." is fabricated familiarity.

**Closing questions.** The draft makes two requests. The guide warns against multi-paragraph messages with multiple asks.

The guide's list of things to avoid covers all channels, so the filler, defensiveness, false familiarity and stacked asks would be faults on a call or on LinkedIn too. Moving this draft to LinkedIn would add further conditions: a first message there includes no attachments and no links, and it makes no pitch. The demo request would give way to something that just opens a door.